`user.interrupt` halts a Claude Managed Agents agent in the middle of its task, but the agent never sees the event as a message. It simply stops, and the interrupt gives it no instruction about what comes next. To redirect the work, the client sends a follow-up `user` event that explains what the agent should do instead.